**Most of my Claude agent's tasks finish quickly, but a few run far longer than the rest. Is there a recognized approach for those stragglers?**

There is. Anthropic's "Latency Optimization on the Claude API" cookbook treats limiting the longest task as a latency lever of its own. The idea is to bound the slowest tasks with limits, and those limits can be enforced in either of two places: by your own code or by the Claude API.

This lever is aimed at the slowest tasks specifically, and it sits alongside others such as input token management, agent loop efficiency, and output token management. As with every lever in the cookbook, check the effect of a limit on an eval that sets a quality bar, so that you know the agent still meets your accuracy target.